Two developers on a language-tutoring app disagree about what the new major version of their Python client for Claude changed. One follows a checklist that a colleague wrote, the other follows a different summary, and the two lists conflict on one item.

The tiebreaker is `MIGRATION.md` in the repository of the `anthropic` Python SDK. That file is the authoritative list of changes for the upgrade from 0.x to 1.x, so when another upgrade checklist disagrees with it, `MIGRATION.md` wins.

The developers fetch the file, apply its version of the disputed change, and note the discrepancy in their upgrade report. They then run `pyright` or `mypy` with 1.x installed, since a type checker flags nearly all of the required edits.